While testing an agent from the command line, a hobbyist building a reading-list helper sends messages but wants to watch the replies arrive as they happen. The preview `ant` CLI can live-tail a Claude Managed Agents session's responses as an SSE (server-sent events) stream of events:

```bash
ant beta:sessions:events stream --session-id "$SES_A" --max-items -1 --format pretty
```

Here `$SES_A` holds the ID of a session he created earlier; any session ID goes in that place. The Code with Claude 2026 workshop "Agents that remember" runs this command in a second terminal and keeps the first terminal for sending messages. He would do the same: start the stream in one window, send from the other, and read the agent's responses in the streaming window.